Five valuation metrics anchor the equity research page that the S&P Global tear-sheet skill produces: P/E, EV/EBITDA, EV/Revenue, P/FCF (price to free cash flow) and Dividend Yield. Each is laid out with a trailing value next to a forward value labeled NTM, for next twelve months. The skill calls this table the Valuation Snapshot and treats it as the centerpiece of the Equity Research Tear Sheet.